**When repeated requests to Claude are more than 5 minutes apart**

Suppose an application resends an identical prompt to the Claude API every 20 minutes. The default lifetime for cached work is too short to help, because it lasts only 5 minutes. A longer option keeps the stored work for 1 hour, in exchange for paying more when the content is written to the cache. These two choices, the 5-minute default and the 1-hour alternative, are the cache durations of Claude's prompt caching feature, which saves processing work so later requests can reuse it.